A ferry operator's setup script asks whether the company has any plugins yet, and installs a starter set if it finds none. One run gets a response with zero rows, concludes that the organization is empty, and begins uploading.

The conclusion was premature. In the Plugins API for Claude Enterprise, List plugins (`GET /v1/organizations/plugins`) can return fewer than `limit` rows, or no rows, while the `next_page` cursor is still set. Only a `null` `next_page` marks the end.

Which client the script uses decides the fix. The list iterators in every SDK except PHP request the next page for as long as `next_page` is set, and so does the CLI, except with `--format raw`. With PHP or cURL, the script must request each page itself and pass that page's `next_page` as `page`.